**Can a caller keep a request out of the traces?**

Yes. Someone who sends a Claude API request is able to omit its OpenTelemetry spans, so the absence of spans doesn't prove that no request was made. Delivery is also best effort, which is a further reason that traces can't serve as a full account of API usage. The caller's control is the sampled flag: turning it off in the `traceparent` header drops the request's spans.